A data engineer, Lucía, proposed dropping her team's slow test job now that Claude was checking pull requests. She pictured Claude compiling the project, running it, and reporting whatever broke.

Code Review, Claude's reviewer for GitHub pull requests on Team and Enterprise plans, doesn't work that way. A review works from reading the diff and the surrounding code, without building or running the code. Several agents examine the change in parallel, looking for issues such as logic errors, security vulnerabilities, or broken edge cases, and a verification step checks their candidate findings against the code.

A result with no findings therefore doesn't show that Lucía's project was built or that its tests were run. Code Review uses AI and may miss bugs, security vulnerabilities, or other issues, so a clean review doesn't mean the code is error-free or secure. Lucía keeps the test job.